The Anthropic git proxy, also called Anthropic-managed git, handles git traffic for sessions in Claude Code self-hosted environments, which are in public beta on Team and Enterprise plans. When Anthropic serves a session, the runner's clone and the session's own fetches and pushes go through Anthropic and are authenticated with the session's own short-lived token. The GitHub credential that Anthropic applies depends on the session type. A user session gets the GitHub OAuth token stored for the person who created it. A bot or agent session gets the GitHub App installation token of your organization.